**I'm on Max and `/usage` in Claude Code shows a dollar amount. Am I being charged that on top of my plan?**

*I saw an "Estimated cost" line after a long session and panicked a little.*

That number isn't your bill. The Session block of Claude Code's `/usage` screen reports API token usage and is aimed at API users. On the Pro, Max, and Ultra plans, the `Estimated cost` figure does not represent what you owe.

The parts of the screen that matter to a subscriber are on the same `/usage` view: plan usage bars, activity stats, and a usage breakdown. If you want to know how usage credits are billed on a paid plan, the Claude Help Center article "Manage usage credits for paid Claude plans" explains it.